**Why `print()` shows nothing in a local MCP server**

A developer who adds a print statement to a tool on a local Python MCP server usually sees no text:

```python
# Inside a tool:
print("Searching rooms")        # doesn't show up while the server runs
```

The cause is stdio, short for standard input and output. An app such as Claude Code launches the server as a program on the same computer and reads its answers from standard output, so that stream goes to Claude Code instead of the terminal and is reserved for MCP messages. Use `logger.info("Searching rooms")` from Python's `logging` module instead, since its lines reach standard error immediately.